`"$defaults"` is an entry for Claude Code's auto mode configuration, supported since version 2.1.118. It can be included in `autoMode.allow`, `autoMode.soft_deny`, or `autoMode.environment`. When it is included, the custom rules in that setting are added alongside the built-in list instead of replacing it. The entry is written with its dollar sign:

```text
"$defaults"
```